**Q: People keep mentioning "secondary considerations" on our obviousness chart, and I'm a little lost. Which ones does the claude-for-legal claim chart tool look at?**

The `/claim-chart` skill in Anthropic's claude-for-legal repository names five secondary considerations for patent obviousness under §103: commercial success, long-felt need, failure of others, industry praise and copying. Its authority for them is *Graham v. John Deere Co.*, 383 U.S. 1 (1966). They come up in Step 6, the invalidity thresholds, where the skill tells Claude to flag them. The same step has Claude flag explicit teaching, suggestion or motivation, market or design-need motivation, and reasonable expectation of success.